# Briefing for Developers Moving from Immersive Mode to Camera Mode in Zoom Apps

This briefing is for developers who know immersive mode of the Zoom Apps Layers API and are starting on camera mode, which draws onto a single user's camera video. It relies on the camera mode example in the `zoom-apps-sdk` skill of the partner-built Zoom plugin in `anthropics/knowledge-work-plugins`.

**What carries over.** The `drawWebView` method is supported in immersive mode and in camera mode alike. The audience also stays the same, since all participants see the result in both modes. Camera mode changes where they see it: the content shows up only on the feed of the user who runs the app.

**What needs recalculating.** Coordinates use a different unit. Immersive positions and sizes are CSS pixels, whereas camera mode works in raw pixels based on the `renderTarget`, the size of the virtual camera frame, which defaults to 1280x720. A bottom-third webview overlay is therefore sized from the `renderTarget` dimensions, with `config` being the value returned by `zoomSdk.config()`:

```javascript
const rtWidth = config.media?.renderTarget?.width || 1280;
const rtHeight = config.media?.renderTarget?.height || 720;

await zoomSdk.drawWebView({
  x: 0, y: rtHeight * 0.67,
  width: rtWidth, height: rtHeight * 0.33,
  zIndex: 2
});
```

**What is new.** Camera mode adds an option that immersive mode never uses. Passing `cameraModeMirroring: true` to `drawParticipant`, the method that draws participant video, mirrors the picture for self-view. It is available in camera mode in v5.13.5 and later, and the example marks it as not applicable to immersive mode.